An issuer mismatch, a key ID missing from the key set, a subject that the rule doesn't match, a token that lasts too long: these failures are named `jwt_issuer_mismatch`, `jwt_kid_not_in_jwks`, `match_subject_prefix` and `jwt_lifetime_too_long`. A workload exchanging an Idira Secure Workload Access JWT-SVID, its SPIFFE identity token, for Claude API access through Workload Identity Federation sees a `401` `authentication_error` when the exchange is refused. The place to find which reason applied is the Claude Console's Authentication events tab.